A request in a Claude API agentic task is cumulative. It holds the system prompt, the tool definitions and every turn that came before it, so each request is larger than the last. Because the history both grows and is sent again on every turn, the total cost of the task rises with roughly the square of the number of turns. The relationship is approximate, but it means turn count weighs on the bill far more heavily than a flat per-turn price would suggest.